Anthropic's "Common workflow patterns for AI agents—and when to use them" (March 5, 2026) offers four questions for picking a pattern. Can a single agent handle the task effectively? If yes, don't use workflows at all. Does the task have clear sequential dependencies? Use sequential workflows. Can subtasks be processed independently and simultaneously, and would faster completion help? Consider parallel workflows. Does quality improve meaningfully with iterative refinement? Consider evaluator-optimizer patterns, where one agent generates and another evaluates.